**Do I have to ask Claude for a diagram every time?**

*Yesterday a chart appeared in Claude's reply without my requesting it. Today I got plain text on a similar topic. How do I get one?*

Both routes work. Claude's inline visuals, meaning the diagrams, charts and interactive pieces that it builds inside a chat answer, trigger on their own when a visual would help the explanation. That accounts for the chart you saw yesterday. When you want one and don't want to wait for Claude to offer it, ask directly. A request such as "Help me understand with a well crafted, interactive, dynamic visualization" at the end of your question is a direct way to do it.